**Letting the token exchange through a perimeter**

Kenji works on networking for a ferry company. The Google Cloud project where Claude's sign-in token gets traded for access sits inside a restricted boundary, and he needs to open it for that first step.

For a Claude Tag Google Cloud identity connection, this is the token exchange. When the workload identity pool's project is inside a VPC Service Controls perimeter that restricts the API, Kenji adds an ingress rule covering `sts.googleapis.com` in that project, allowing any identity (`ANY_IDENTITY`) from any source (an access level of `*`). Google requires this rule to allow any identity.

As a result, anyone can send a token to any pool in the project, though each provider still decides which tokens to accept. Before adding the rule, Kenji confirms that Claude's provider has its attribute condition and that every other provider accepts only tokens he trusts.